Would this detail change what the reader does next? If the answer is no, Claude Fable 5 can be told to leave it out, and that is the intended route to shorter output. Squeezing the remaining text into jargon, abbreviations, sentence fragments or chains of arrows (A → B → fails) is the route to avoid. The brevity prompt for Claude Fable 5 draws this line because it treats concise and readable as different qualities and puts readability first.